The MCP Inspector can test the prompts of an MCP (Model Context Protocol) server, which are the pre-built instructions that the server offers to clients. Testing takes three steps. First, open the Prompts tab in the Inspector. Next, select the prompt to be tested. Finally, provide any parameters that the prompt requires, such as a document id for a prompt that formats documents.